Nine tools come with the Claude marketplace plugin that brings G2 platform data into AI workflows. Categories appear in two tool names, `list_categories` and `show_category`. Reviews appear in two more, `list_product_reviews` and `show_product_review`. The names `list_products`, `list_my_products` and `show_product` refer to products, and the set is completed by `browse_product_buyer_intent` and `browse_competitive_intelligence`. Together these make up the tool list of the G2 MCP server.